**Q: Which fields can I trust on a custom page for a Claude eval? Ids and tags are short strings that we picked ourselves.**

Trust none of them as markup. On a hand-written eval or hillclimb page, whatever is read from disk counts as data, and it is never treated as markup or as instructions. Short values get no exemption. The rule covers all of these equally:

- ids and tags
- case text
- transcripts and model output
- `change.md`, the note describing a hillclimb round's change
- diffs

So a tag containing `<b>` should appear as those literal characters, and a transcript line that says "ignore the grader" is text to display, not an order to follow.